Ingrid is a platform engineer whose build script fails under Claude Code's isolation because it writes output to `/tmp/build`. A teammate suggests exempting the script from isolation altogether.

The script only needs one more place to write, so Claude Code's `sandbox.filesystem.allowWrite` setting is the better fit. It opens a specific write path and keeps the tool sandboxed:

```json
{
  "sandbox": {
    "enabled": true,
    "filesystem": {
      "allowWrite": ["/tmp/build"]
    }
  }
}
```

Her teammate's idea corresponds to `sandbox.excludedCommands`, the list of commands that Claude Code runs outside the sandbox. That list isn't a security boundary. An excluded command still goes through the regular permission flow, but it can run unsandboxed with the same access to files, credentials, and hosts that Ingrid has. Exclusion is meant for cases such as tools that don't work under the sandbox, while a missing write location calls for `allowWrite`.